Versions 4.4.7 and 3.1.0 are the releases of Chart.js and chartjs-plugin-annotation named in the script URLs of an HTML earnings preview report. Both files come from jsDelivr, and both tags include `crossorigin="anonymous"` along with a sha384 `integrity` hash. The annotation plugin is loaded like this:

```html
<script src="https://cdn.jsdelivr.net/npm/chartjs-plugin-annotation@3.1.0/dist/chartjs-plugin-annotation.min.js" integrity="sha384-3N9GHhCtN3CQef6tNfqgZlv7sQLYIkcChN+uaTZ7xVdzKYp/SjBNPxa92+hM7EAY" crossorigin="anonymous"></script>
```

That tag, and the matching one for `chart.umd.min.js`, appear in the `<head>` of `report-template.md`, the template for the S&P Global plugin's earnings-preview-beta skill.